Priya leads a mobile team and has written a Claude Code shortcut for reviewing pull requests. Her teammates keep asking which value goes first when they type it: the number, the urgency or the reviewer's name.

The command-development skill in Anthropic's plugin-dev plugin (repository anthropics/claude-plugins-official) covers this with `argument-hint`. A slash command is a Markdown file holding a prompt for Claude, and `argument-hint` is a field in the YAML frontmatter at the top of that file. It is a string with no default, and it documents the command's expected arguments for autocomplete. Priya adds:

```yaml
---
argument-hint: [pr-number] [priority] [assignee]
---
```

The skill names three benefits of the field. It helps users understand the arguments, it improves command discovery, and it documents the command's interface.